A recipe app turns pasted blog posts into tidy ingredient lists. The developer notices that the first request after each change to the output format is slow, while the ones after it are quick.

That pattern comes from structured outputs on the Claude API, the feature that holds Claude's response to a JSON schema given in `output_config.format`. A new schema has to be compiled, and that one-time cost adds latency to the first request. Later requests with the same schema use a cache that lasts 24 hours, so the app benefits from reusing one stable schema.

Claude Opus 5.6 and Claude Sonnet 5.6 have a caveat: they can compile the same JSON output schema again on a later request. Compiling often can return a 429 or 529 error, so the app's error handling should expect those two status codes.